The lifecycle of Claude Mythos 5.2, the Claude model reserved for verified organizations, is defined by a release date and a retirement commitment. Release took place on November 9, 2026. Retirement is listed as "Not sooner than November 9, 2027", one year after release. That second date is the earliest point at which retirement can occur, not a statement that the model will be retired on that day.